**Add to bundle button in the Claude Tag Gateways table**

**Add to bundle** is the button in a gateway's row of the **Gateways** table on Claude Tag's **Federated agent access** page. It puts an already registered gateway into a bundle, a set of connections that gets applied to channels. On a row whose gateway is already in a bundle, the label is **Add to another bundle**. Use it instead of typing the gateway's address again, because entering a registered address normally reruns the connection check, leaves the stored result unchanged, and then moves on to the bundle step.